**The claude-for-legal Law Student Plugin doesn't write answers, but I figure I still need to check my school's rules before using it on a take-home. Right?**

Right. The law-student README in Anthropic's repository says to check your school's honor code and your professor's syllabus policy on AI tools before using the plugin on any graded work, including take-home exams, graded writing assignments, journal notes, and papers. It notes that many schools prohibit or restrict AI use on graded work, with rules varying by course and professor. Using the plugin where prohibited is an honor code violation, and "the consequences are yours, not the tool's." When in doubt, ask your professor in writing. The README also warns, "Don't work around the guardrails."